**Q: Returning user. Do I need to reopen their old session for the agent to remember them?**

No. In Claude Managed Agents (public beta; the API may change), memory carries over through the memory store, a container of text files mounted in the agent's environment. Create a brand new session and attach the same store by reusing the `memory_resource` from the earlier session. In the Python SDK:

```python
memory_resource = {
    "type": "memory_store",
    "memory_store_id": store.id,
    "access": "read_write",
    "instructions": (
        "This customer's personal preferences: sizes, style, budget, and "
        "materials to avoid. Check it at the start of every conversation "
        "and update it whenever you learn something new."
    ),
}

session_two = client.beta.sessions.create(
    agent={"type": "agent", "id": agent.id, "version": agent.version},
    environment_id=environment.id,
    resources=[memory_resource],  # same store, new session
)
```

The `agent` (model, system prompt and tools) and `environment` (the container) can be created once and reused across customers and sessions.